Claude in Excel is Anthropic's way of bringing Claude into a Microsoft Excel spreadsheet. It appears as a sidebar within the open workbook. From that sidebar it reads the data in the file and edits the workbook in response to what the user types, so the work happens as a conversation that takes place in the spreadsheet itself.